**Q: The default MCP tool timeout is 180 seconds, so I set it to 180 explicitly to lock it in. That changes nothing, correct?**

It does change behavior. In Claude Desktop on 3P (third-party deployments), `mcpToolTimeoutSec` sets the per-call timeout for MCP tool calls in seconds. It is an integer from 60 to 3,600, available since version 1.37937.0.

```json
{"mcpToolTimeoutSec": 180}
```

Once set, the limit applies in Code too, which has no timeout when the key is unset. Time spent on forms, file approvals and transfers also counts toward it. With the key unset, that time does not count on the device for `managedMcpServers`, up to an hour a call. An explicit 180 therefore allows less time than leaving the key unset.